"Does the response include a runnable code block? Does it cite the requested source?" Questions like these name specific properties that can be checked, and a rubric built from them gives an LLM judge (a model grading eval outputs) greater stability and simpler calibration. Asking only "Which response is better?" lets the judge's own priors set the criteria, so scores shift from one judge version to the next. The contrast is made in `audit.md` of Anthropic's eval-audit-and-sweep skill, under the check "Concrete rubric, not vibes."